**The budgeting chat Claude can't find**

Last week Nadia, a dental hygienist, had Claude go through her linked accounts to work out a monthly savings target. In the same conversation she mentioned an upcoming move. Today she asks, "Can you find our conversation about my savings target?" and Claude turns up neither the chat nor the move.

The cause is how Personal Finance in Claude interacts with memory and chat search. Once Claude has used a person's linked accounts in Personal Finance in a chat, it is designed not to save anything from that chat to memory and not to search that chat later. The exclusion covers the chat as a whole, so the remark about moving falls under it too.

If Nadia wants Claude to remember the move, she can mention it in a different chat, one where her linked accounts aren't used and memory is on.